Error messages from an Agent Skill script directly shape the agent's next attempt. A helpful one states what went wrong, what was expected and what to try. The example below lists the accepted values of the `--format` flag and repeats the value it received:

```
Error: --format must be one of: json, csv, table.
       Received: "xml"
```

An opaque message like "Error: invalid input" wastes a turn.